A user who wants to know when an app last used their transcription account, turn off AI access, or remove a connection entirely can do all three in one place. Every connected app appears there. For the Scriptivox plugin listed in the Claude marketplace, that place is the user's Scriptivox Connected apps page.